"Unproven" is the mark that Stage 1 (Default Attack Surface Reduction) of the Claude Security plugin's attack-surface-analysis skill gives a candidate whose reachability trace cannot be completed. A candidate is code suspected of being reachable in the default configuration while unused by default functionality, and the trace is the recorded code path from an entry point to it. Claude keeps an unproven candidate out of every claim and every count, and the report names what blocked the trace.